Claude Opus 4.8 can be made less verbose through a prompt instruction. One example is:

```text
Provide concise, focused responses. Skip non-essential context, and keep examples minimal.
```

If a specific kind of verbosity shows up, such as over-explaining, further instructions can target it. Positive examples, which demonstrate communication at the appropriate level of concision, tend to work better on Claude Opus 4.8 than negative examples or directions about what the model should not do.